**Q: How do our CI jobs log in after we move Claude Code to Claude Enterprise? Nobody's there to run /login.**

Pipelines and scripts don't use `/login` at all, so a team migrating from Claude Console to Claude Enterprise has two options for them.

The first is to keep a Console org and its API keys for automation, and migrate only the interactive developer seats.

The second is to give CI an Enterprise credential. While signed in to the Enterprise organization, run:

```
claude setup-token
```

Take the token it prints and set it as `CLAUDE_CODE_OAUTH_TOKEN` in your CI environment.

Whichever you choose, don't remove the existing CI credentials until one of these two arrangements is in place.